**We might swap the Claude model behind our memory-enabled agent. Since every model supports the tool, the zero data retention picture stays identical, doesn't it?**

That doesn't follow, because model support and zero data retention (ZDR) eligibility are separate questions. All Claude models can use the memory tool, the client-side tool for storing files across conversations, through the Messages API. Its ZDR status, however, is eligible with restrictions that apply to Covered Models. Before you count on ZDR, find out whether the model you are moving to is a Covered Model, and if it is, review the restrictions that apply. Repeat that check for each model change on your `/v1/messages` requests that use the `memory` tool.